**Q: Admin here. We use an exclusive `managed-mcp.json`, and `claude --chrome` gets blocked. Any way to have both?**

There is, since Claude Code 2.1.282. That version added a managed setting called `allowClaudeInChromeWithManagedMcp`, which lets `claude --chrome` run alongside an exclusive `managed-mcp.json`. It belongs in managed settings, the admin policy for Claude Code. The release also changed the error that appears when Chrome is blocked so that it names `allowClaudeInChromeWithManagedMcp`. A developer who hits the block can read the setting's exact name in the message and pass it on to you.